**How long until a Claude project tag change is reflected in reports?**

Allow some hours for the change to arrive, and 1 or 2 days for the gap to be corrected. This applies when you manage project tags, a beta feature, through the Claude Admin API. Until the change reaches reports, usage that happened after it can appear under the project's previous value or under no value at all. Reports usually correct this within 1 or 2 days.

If you retag a project on Monday morning and see Monday afternoon's usage untagged, that fits the normal delay. To check what the project holds now, call `GET /projects/{claude_project_id}/tags` under `https://api.anthropic.com/v1/organizations/apps`.